The requirements and design play in Anthropic's AI-native SDLC playbook has two prerequisites: an `intent.md` file, which is the proto-spec of the idea, and the organization's brand, security, compliance and UX policies written as skills. The only infrastructure it lists is a product owner with Claude access, and no engineering skill is required. Claude produces the spec, and the product owner reviews it but doesn't write it.